**Check the form field, trust the internal call**

A value typed by a user or returned by an external API crosses a system boundary and should be validated. A value passed between internal functions, or guaranteed by the framework, can be trusted. Error handlers, fallbacks and checks for situations that cannot occur are left out. A developer who wants Claude Opus 4.5 or Claude Opus 4.6, both prone to overengineering, to draw the line this way can use the Defensive coding rule from Anthropic's sample prompt to minimize overengineering.